**Q: Does the description on an MCP server prompt matter, or can I put any placeholder there since the real content is in the messages?**

It matters, because the description is there so that users understand what the prompt does. Every prompt in an MCP server should carry a clear one. In a Python server, it goes in the `@mcp.prompt()` decorator next to the name:

```python
@mcp.prompt(
    name="format",
    description="Rewrites the contents of the document in Markdown format."
)
```

The name "format" says little by itself, while the description states both the action, rewriting a document's contents, and the output format, Markdown.